**How to edit a LaTeX file that Claude sent you in Claude Science**

Before you start on a Team or Enterprise plan, know that the Claude Science LaTeX editor requires **Artifacts** to be on, as do interactive viewers and comments. If the editor is missing, ask an Owner to check **Organization settings > Artifacts**.

Your plan decides what happens next. On Pro, Max, Ultra, and most Team plans, a `.tex` file that Claude sends in a chat opens directly in an editor. On Enterprise plans, or whenever your file opens with an **Edit** button, use these steps:

1. Open the `.tex` file. You see its **Source**, and you see its **PDF** too if Claude compiled one.
2. For a file made in the cloud, bring the PDF up to date. Select **Make PDF** when no PDF exists, or **Recompile** when the existing one is out of date.
3. Select **Edit** and change the document.
4. Select **Done**. Claude saves the file and compiles a new PDF.

Step 4 has one exception. If Claude made the file on your own compute, **Done** saves your changes but does not compile them. In that case ask Claude in the chat for a new PDF, for example: "I edited the methods paragraph in the `.tex` file. Please make a new PDF from it."